**A shared settings file, a different key for each teammate**

Olu administers tooling for a small game studio. Everyone shares one file of agent tool settings, but each person has their own keys, so teammates keep hand-editing the file and overwriting one another's values.

In a `.mcp.json` file, which the Claude Agent SDK loads via `settingSources` to configure MCP (Model Context Protocol) servers, a reference such as `${API_KEY}` expands the environment variable at runtime. It works in both `env` and `headers` of entries under `"mcpServers"`:

```json
{
  "mcpServers": {
    "api-server": {
      "command": "npx",
      "args": ["-y", "<MCP_SERVER_PACKAGE>"],
      "env": { "API_KEY": "${API_KEY}" }
    },
    "secure-api": {
      "type": "http",
      "url": "https://api.example.com/mcp",
      "headers": { "Authorization": "Bearer ${API_TOKEN}" }
    }
  }
}
```

Olu swaps `<MCP_SERVER_PACKAGE>` for the real package name. Each teammate sets `API_KEY` and `API_TOKEN` in their own environment and leaves the file alone.